# Worked example: storing Claude Desktop on 3P logs in S3 and testing content capture

An administrator has set the `userPrompts` and `toolDetails` categories in `otlpContentCapture` for Claude Desktop on third-party (3P) and wants proof that one device sends both. She gives the OpenTelemetry Collector credentials that can write to a bucket, limits read access to the analysts, and adds this exporter:

```yaml
exporters:
  awss3/claude:
    s3uploader:
      region: <region>
      s3_bucket: <bucket-name>
      s3_prefix: desktop
      unique_key_func_name: uuidv7  # no two files get the same name
    marshaler: otlp_json
service:
  pipelines:
    logs:
      receivers: [otlp]
      exporters: [awss3/claude]  # plus your existing exporters
```

After restarting the collector, she picks a check name that she has not used before, made of letters, digits, and hyphens: `desk-42`. On the device she opens a new Code session (a new task also works), sends `Run this command: echo desk-42-capture-check`, and approves the command when Claude asks.

Because a session has now run, OTLP JSON files appear under `desktop/year=<YYYY>/month=<MM>/day=<DD>/hour=<HH>/minute=<mm>/`. About ten seconds after Claude's reply, she creates an empty folder named `s3-check`, downloads into it the files written since she sent the prompt, and searches it:

```bash
grep -rohE '(prompt|tool_input)"[^}]*desk-42-capture-check' \
  s3-check | sort -u
```

With the file exporter, the same search would point at `/var/log/claude-otlp` on the collector's host.

The output has one line beginning with `prompt` and one beginning with `tool_input`. The first confirms that `userPrompts` is on, so what people type is being sent. The second confirms that `toolDetails` is on, so the inputs of Claude's tools are being sent. She deletes the `s3-check` folder when she is done. For her next check, she will use a different name in both the prompt and the search.